**Advice column: "I lengthened my agent's cache TTL in one place. Is that enough?"**

*My Claude API support agent has an explicit `cache_control` marker on its system prompt, plus `cache_control` at the top level of the request for automatic caching. I want the 1-hour cache lifetime, so I wrote this:*

```json
"cache_control": {"type": "ephemeral", "ttl": "1h"},
"system": [
  {"type": "text", "text": "<static instructions>", "cache_control": {"type": "ephemeral"}}
]
```

Your structure is the robust one for agent loops, wherever automatic caching is available. The marker on the last static system block guarantees a read point for the costly shared prefix regardless of what later changes in `messages`, and the top-level field follows the growing conversation tail.

The TTL edit is incomplete, though. Each of those two fields defaults to 5 minutes independently. Your system marker still creates a 5-minute entry, and the automatic entry that comes later in the prompt lasts 1 hour. The Claude API's ordering rule requires entries with the longer TTL to appear before entries with the shorter one, and your request has them backwards.

To put the whole loop on 1 hour, set it on both:

```json
"cache_control": {"type": "ephemeral", "ttl": "1h"},
"system": [
  {"type": "text", "text": "<static instructions>", "cache_control": {"type": "ephemeral", "ttl": "1h"}}
]
```

A mixed setup is also permitted in the other direction: `ttl: "1h"` on the system marker with the automatic tail left at 5 minutes. The longer lifetime comes first, so the rule holds.

If you later want different lifetimes for individual blocks, say 1 hour for reference material and 5 minutes for another block, explicit markers are the only means of setting them, and every 1-hour entry must precede any 5-minute entry.